**Q: Does Claude design the layout of the intake documents itself, and what happens to a field with no data?**

The layout comes from templates. The prospect-intake skill in Anthropic's Claude for Financial Advisors plugin tells Claude to read each output's template in the skill's `templates/` folder before writing that output, for example `templates/prospect-summary-template.md` or `templates/analyst-handoff-template.md`. The template is the document's skeleton, and Claude keeps its section headings and line labels as written. Every field gets filled. Where the data wasn't shown on any file provided, Claude marks the field "— not shown on file provided" and does not silently leave it blank.